**Why Claude asks before opening a server's documents**

A user in a task or chat may see Claude ask permission before it lists what a managed MCP server holds, and ask again before it reads a document there. Those prompts cover the server's resources, which Claude can reach alongside the server's tools in Claude Desktop on 3P 20.24353.0 or later. No such prompt appears when a task skips all approvals (bypass permissions mode), except where an administrator has given the `"*"` entry of that server's `toolPolicy` the value `"ask"`.